Aggregate confidence in the Brand Voice plugin, Tribe AI's plugin for Claude Cowork, is the overall confidence of a generated brand guideline, calculated as a weighted average of section scores. The weights are Voice Attributes 30%, Messaging Framework 25%, Tone Matrix 20%, Terminology 15% and Language Patterns 10%. Ratings convert to numbers as High = 1.0, Medium = 0.6 and Low = 0.3. In the methodology's example, High Voice Attributes (0.30), Medium Messaging (0.15), Medium Tone (0.12), High Terminology (0.15) and Low Language (0.03) add up to 0.75.